`tool_reference` blocks limit how a tool call can be answered in a Claude Messages API request that uses async tools, meaning one that has the wait tool, a running result, or a late result. A call that returns these blocks accepts one result only. If a tool can return them, wait until the tool has finished and answer each call with one final result. Keep other blocks, such as text, images or documents, out of that result.